**`unSubscribe` and `StopRawRecording` in the Zoom Windows Meeting SDK**

`unSubscribe` and `StopRawRecording` are the two calls that end raw video capture in the Zoom Windows Meeting SDK. First, `videoHelper->unSubscribe(userId, RAW_DATA_TYPE_VIDEO)` detaches the app from that user's video stream. After that, `StopRawRecording()` on the recording controller, `recordingCtrl`, stops raw recording. The Zoom plugin's raw video capture guide wraps each call in a check that its pointer is non-null:

```cpp
// Unsubscribe from video stream
if (videoHelper) {
    videoHelper->unSubscribe(userId, RAW_DATA_TYPE_VIDEO);
}

// Stop raw recording
if (recordingCtrl) {
    recordingCtrl->StopRawRecording();
}
```